"Has anyone who sells things for a living had a hand in this?" asks a skeptical merchandising director when a colleague forwards her an AI adoption framework from a technology company. She has read enough advice written far from a shop floor or a checkout page.

For the framework in "The enterprise AI transformation guide for retail," Anthropic answers that question in the foreword. It says it developed its structured approach while working alongside retail leaders like Shopify, L'Oréal, and Lotte Homeshopping. The three companies are offered as examples of those leaders. What Anthropic developed is a sequence that begins with stakeholder alignment and governance, moves to strategic pilots, and ends with scaling what works. When her colleague asks whether the provenance satisfies her, the director has three named companies to weigh: Lotte Homeshopping, L'Oréal, and Shopify.